No restart separates writing a new rule file from having it take effect, and the next tool use is the point at which the file is read. This holds because the hooks that read the rules have already been loaded. The behavior belongs to hookify, the plugin in Anthropic's anthropics/claude-plugins-official repository whose `/hookify` command creates rules to prevent unwanted behaviors.